The destination count limit for Claude API OpenTelemetry export is 10 per organization, and disabled destinations are part of that count. Clicking **Disable** on a destination (an OTLP endpoint that receives spans) therefore opens no slot for a new one. A separate limit applies inside each destination: at most 1,000 workspaces can be selected for it.